On a Linux server that hosts Claude Code sessions for her team, an operator also opens her own sandboxed session from her home folder to tidy the directory where the hosted work lives. After an update, her edits to that directory are refused.

Claude Code 2.1.345 (December 10, 2026) made a breaking change to who can edit a self-hosted runner's `--base-dir` folder on macOS and Linux. Other sandboxed sessions now have two ways to edit it: they must start in that folder, or the folder must be allowed in user or managed settings. The operator can change into the `--base-dir` folder before launching her session. If she prefers to start elsewhere, she can allow the folder in her user settings, or an administrator can allow it in managed settings.